Since a profile's scope set rides on every token it mints, mixing organization administration and routine Claude API inference in one `ant` CLI profile puts the privileged scope on routine calls. Splitting the work avoids that: one unprivileged profile for daily inference, such as `default`, and one dedicated privileged profile, such as `admin`. Naming the privileged one at login also activates it, so move off it afterwards:

```sh
ant profile activate default
```

To pick a profile for a given call, use `--profile` or `ANTHROPIC_PROFILE`.